Why did an agent for a language school open a page outside its allowed sites? The developer had configured a URL check, and her driver also swaps retired lesson links for mirror addresses just before each page load.

The order of steps explains it. In the browser toolset of Claude Platform's Python and TypeScript SDKs (beta), a driver that overrides `execute` handles a call in this sequence:

1. The configured checks run: the URL policy, the file policy, and `confirm`.
2. The override's code before the parent's `execute` call runs, and it may change the input.
3. The parent's `execute` runs.
4. The override's code after that call receives the result.

Her link swap happens in step 2. The URL policy saw the original address, and the SDK doesn't check changed input a second time. Her override has to make sure that any address it substitutes is acceptable.